A crossword-hint app shows players Claude's reasoning in a fold-out panel. One tier runs on Claude Haiku 4.5 with a set amount of reasoning per request, and the developer is about to write separate display and cost-tracking code for that tier.

That second code path isn't needed. The set amount comes from extended thinking on Claude Platform: thinking type `"enabled"` with a fixed budget in `budget_tokens`. Its thinking blocks, display, streaming, and billing follow the same rules as adaptive thinking.

Extended thinking is deprecated. It exists for earlier models and belongs where adaptive thinking isn't available, as on Claude Haiku 4.5. For a tier on a model that offers adaptive thinking, such as Claude Sonnet 4.6, the developer moves requests that set `budget_tokens` to adaptive thinking and effort.